**Nobody is watching; only the end time matters**

*Terse:* Scoring a backlog of survey answers with the Claude API. Sequential loop, one answer per request. Care only about when it's all done. Levers?

*Answer:* Two. First, the answers are independent tasks, so run them concurrently instead of one after another. Second, pack several answers into a single request, provided that the task allows it. Once you do this, your rate limits become the bound on the job's total time, so look them up to know the ceiling. Packing carries a quality risk: the model now reads several answers together, which is a different input from one answer alone. Check the quality of each item's score on an eval before switching the whole backlog over.